An environment key created in the Claude Console won't get a self-hosted worker connected to the Claude Platform on AWS endpoint. For Claude Managed Agents on that platform, a worker on a self-hosted environment has to prove its identity another way. It can present an API key that was generated in the AWS Console, or it can authenticate through AWS IAM using SigV4. Either method takes the place of the environment key.